A user who wants to ask about work in progress, create a new record or update an existing one, or move a workflow forward, all without switching to another tool, is the user that one Claude marketplace plugin is meant for. That plugin is Hive, which connects Claude to the user's Hive workspace.